The address api.markifact.com is the endpoint reached by the Markifact connector, one of the components in a Claude marketplace plugin. Alongside that connector, the package includes two skills, one named ad-library and the other named getting-started. Together, the connector and the two skills make up the plugin Ad Library by Markifact.